Once an administrator has removed someone from the organization in the Enterprise Admin Console, that person's Claude Desktop 3P app fails to download the configuration the next time it starts. A block on other accounts, if the device has one, survives the removal and lasts until it ends or somebody takes it off. The former member gets back to standard Claude Desktop by clicking **Restart** when a **Restart required** prompt appears, or by choosing **Return to Claude.ai sign-in**.